Kwame maintains an internal dashboard for a logistics team, showing which Slack channels have which Claude configuration. One row has started failing with a not-found response, although the identifier that he stored worked last week.

His dashboard calls Get Bundle Target in Anthropic's beta Claude Tag API. A Bundle Target is the attachment of a Bundle to a Slack channel or Slack workspace, and the endpoint returns one of them:

```http
GET /v1/organizations/claude_tag/bundles/{bundle_id}/targets/{target_id}
```

The endpoint returns 404 when `target_id` is the identifier of another Bundle's Bundle Target, and also when the Bundle Target was detached. That gives Kwame two things to check: whether the row pairs the `target_id` with the wrong `bundle_id`, and whether a colleague detached the Bundle from that channel during the week.